A two-person team sells a connector that feeds AI spending into spreadsheet templates for small agencies. Its HTTP library announces itself with a generic default name, and the developer is going through a last checklist before release.

For integrations built on the Usage and Cost Analytics API (beta), Anthropic asks developers to set the User-Agent header, which helps Anthropic understand usage patterns. The form is the app name, a slash, the version, and the app's URL in parentheses:

```text
User-Agent: YourApp/1.0.0 (https://yourapp.com)
```

The team substitutes its own product name, version and site. This header accompanies the two that every request to the API needs, `anthropic-beta: analytics-usage-cost-2026-08-24` and `anthropic-version`, on calls to both `GET /v1/organizations/analytics/usage` and `GET /v1/organizations/analytics/cost`.